A Claude for Government key that was never revoked starts working again as soon as its setting is switched back on. Anyone who wants a key, such as an admin API key, gone for good has to revoke it, because switching a setting off leaves existing keys in place. This holds for three settings: **Tenant usage keys**, **Analytics API**, and **Compliance API**.